**Q: We normally manage AWS permissions through IAM. Can I grant Anthropic access to our KMS key that way for Claude's CMEK feature?**

No. With customer-managed encryption keys (CMEK) on AWS KMS, Anthropic's role must be given access in the key policy itself. Granting it through IAM in place of the key policy causes verification to fail. To see what the key policy currently contains, print it with the AWS CLI:

```bash
aws kms get-key-policy \
  --region <REGION> \
  --key-id <KEY_ARN> \
  --policy-name default
```

If the output doesn't give Anthropic's role access, add that access to the key policy and verify the key again.